**Several failures from the External Storage delete are all 400s. How do I tell them apart in code?**

Look at `error.details.error_code` in the response body. The Claude API's beta Delete External Storage endpoint (`DELETE /v1/organizations/external_storage/{external_storage_id}`) puts its endpoint-specific codes there, so the HTTP status alone isn't enough: `external_storage_in_use`, `external_storage_in_workspace_policy` and `invalid_storage_arn` all arrive with status 400, while `sandbox_egress_restricted` arrives with 403.

Your handler should also cover failures outside that list. Like any method, this one can return the Claude API's general HTTP errors too, so branch on the specific code when it matches one you know and keep a fallback path for everything else.